As the applicable endpoint for the data handling status of Claude's search results feature, Claude Platform names `/v1/messages` with a `search_results` source. Search results are `search_result` content blocks that let Claude cite your own text. The status tied to that endpoint has two parts. Zero data retention is eligible, with restrictions that apply to Covered Models, and HIPAA is eligible. The endpoint entry spells the source as plural `search_results`, whereas the content block type is singular `search_result`.